`TaskNotificationMessage`, which the Python Agent SDK emits when a background task ends, has six required fields and two optional ones. `status` is a `TaskNotificationStatus` with the value `"completed"`, `"failed"`, or `"stopped"`. `output_file` is the path to the task output file, and `summary` summarizes the task result. The optional `tool_use_id` and `usage` (a `TaskUsage`) default to `None`.

```python
@dataclass
class TaskNotificationMessage(SystemMessage):
    task_id: str
    status: TaskNotificationStatus  # "completed" | "failed" | "stopped"
    output_file: str
    summary: str
    uuid: str
    session_id: str
    tool_use_id: str | None = None
    usage: TaskUsage | None = None
```